A chemistry graduate student wants a starting point for testing lab-calculation tools and assumes that any calculator an agent uses can take a logarithm or round a result.

The Claude Cookbook "Tool evaluation" notebook (September 10, 2025; Python, Anthropic SDK) is a fitting starting point, since it runs agents on tasks and reports how the tool held up. She should know that its sample calculator tool is limited. It did not support `round()`, `int()`, `sum()`, `std()`, the logarithms `log`, `log10` and `ln`, or `math` library functions. The agent, whose loop is set to `claude-sonnet-4-6`, hit errors when it tried them. On the pH task it tried all three logarithm notations and found none of them defined.

When she evaluates her own tool, the agent's Feedback field in the report is where errors from unsupported functions are described.